An invoice-processing app in Ruby describes its tools and data shapes as classes. Its developer is moving month-end work into one bulk submission to Claude and has placed those classes straight into each request's parameters.

Message Batches in the Claude API Ruby SDK do not allow that. Each batch request has a `params` hash of message parameters, and `params` doesn't take a `BaseTool` class or a `BaseModel` class. Hashes go there instead.

The class definitions remain useful, because `.to_json_schema` returns a class's schema. For an app-defined `BaseModel` class named `Invoice`:

```ruby
schema = Invoice.to_json_schema
```

The developer puts that schema into the hash passed in `params` for `client.messages.batches.create`, in place of the class itself. The invoice shape stays defined once, in the class, and nobody retypes the schema by hand.